Logs at a used farm-equipment marketplace report a clean run, yet several tractor listings never got their Claude-written summaries. The importer's only error check sits after the reading loop.

Reading Message Batches API results with the Go SDK involves two kinds of failure. If the `ResultsStreaming` stream itself fails, `stream.Err()` reports it after the loop. One failed request is different: it arrives as a result of type `anthropic.MessageBatchErroredResult`, with the API error at `r.Error.Error`.

```go
stream := client.Messages.Batches.ResultsStreaming(ctx, batch.ID, anthropic.MessageBatchResultsParams{})
defer stream.Close()
for stream.Next() {
    result := stream.Current()
    switch r := result.Result.AsAny().(type) {
    case anthropic.MessageBatchErroredResult:
        fmt.Printf("[%s] %s: %s\n", result.CustomID, r.Error.Error.Type, r.Error.Error.Message)
    }
}
if err := stream.Err(); err != nil {
    log.Fatal(err)
}
```

The marketplace needs both checks. A `Type` of `"invalid_request_error"` means that the request must be fixed before it is resubmitted.